The reg-gap-analysis skill in Anthropic's ai-governance-legal plugin (anthropics/claude-for-legal) loads a company's current state from five sections of the practice profile at `~/.claude/plugins/config/claude-for-legal/ai-governance-legal/CLAUDE.md`:

- `## Regulatory footprint` records what already applies.
- `## Use case registry` records what AI is actually running, and under what conditions.
- `## AI policy commitments` records what has been publicly or contractually committed to.
- `## Vendor AI governance` records what vendor positions are in place.
- `## Impact assessment house style` records what assessment practices exist.